**What should I check about my models before turning on a session budget in Claude Managed Agents?**

Confirm that every model involved has a list price, because the budget is enforced by pricing usage at list rates. The check covers the agent, every roster agent it may delegate to, and the advisor's model. If any of them uses an unpriced model, the budgeted create call returns a 400.

The problem can also appear later. When a running budgeted session's usage comes to include an unpriced model, attempts to change the budget are rejected. To resume, you have to remove the budget with `budget: null`, and since removal is one-way, that session can't be capped again.